**I'm new to this and inherited a job that calls `axt-verify run`. What is it actually doing each time?**

It checks your organization's Access Transparency transparency log (beta) in a fixed sequence:

1. It fetches the latest checkpoint, the log's signed commitment to its entries, and verifies the signature and origin line.
2. It proves that the log is an append-only extension of the checkpoint saved by the previous run.
3. It pages through the Access Transparency events on your Activity Feed.
4. It rebuilds each event's leaves, the event's form as a log entry, and verifies an inclusion proof against them.
5. It compares any event verified earlier with what it recorded at that time.
6. It writes the new checkpoint and its progress to the `--state` file, where the next run begins.